A legacy workspace key is a Claude Developer API key created with **Linked account** set to **Not linked** in the Claude Console. Don't use this type for new integrations. The same setting offers two other types: a personal key, chosen with your own name marked **(you)**, and a service account key, which only organization admins can select.